Guardrails and tool calls can be demonstrated in a Claude API support prompt as well as described. Suppose an insurer wants its chatbot to refuse politely when a product is unavailable, and to ask for a car's make, model, year and mileage before requesting a quote. The developer can write both situations out as short customer and assistant dialogues, chosen so that they reflect the ideal customer interaction. Those dialogues are the prompt's example interactions, which Anthropic's Acme Insurance chatbot stores in a Python string named `EXAMPLES`.